After a long planning call, a construction project coordinator has to confirm what follow-up work was agreed and replay the part about the delivery schedule. She already has the identifier of the recorded meeting.

The Zoom MCP server's `get_recording_resource` tool fits this job. It takes a `meetingId`, which here can be a meeting UUID or a recording ID:

```text
get_recording_resource
  meetingId: "MEETING_UUID_OR_RECORDING_ID"
```

The Zoom plugin's zoom-mcp skill says to use it for recording-oriented data such as transcript timelines, summary segments, next-step segments, playback URLs and recording metadata. Next-step segments match her question about follow-up work, and a playback URL matches her need to replay the call. The tool requires the scope `cloud_recording:read:content`, and any direct URL it returns must be fetched with the same bearer token.